**Q: If a rep tried to add someone to a sequence, that attempt counts toward sourcing the deal even if it didn't go through, doesn't it?**

It does not, at least in path A of the roi-attribution skill in the partner-built Common Room plugin. Path A is the action-first domain match, which links rep action rows to companies that later opened opportunities. Only rows with `status: "succeeded"` can source an opportunity; rows marked `started` or `failed` cannot.

Two related rules shape the results. The same contact can appear several times among the action rows. And the first touch that Claude reports for an opportunity is the earliest action that qualifies, which may be later than the earliest row on that domain.